**The Reviewer and auto-review in Claude Science**

Claude Science, the scientific research tools in Claude, provides two ways to have Claude check its work after it has run code. The first is the Reviewer, which the user runs from the chat's activity panel. The second is auto-review, which the user turns on. Auto-review has a cost: it draws down the user's usage faster. It also doesn't run in Cowork, where the user starts the Reviewer by selecting **Review** in the side panel of a new task in the Claude desktop app, version 19.56994.0 or later.